**What the workspace and channel enable switches each turn off**

**Enable Claude Tag in this workspace** covers a Slack workspace's channels: when it's off, Claude is off in all of them except any channel whose own enable switch is on. **Enable Claude Tag in this channel** covers a single channel, and when it's off, Claude is off in that channel. Both Claude Tag switches are available on the Enterprise plan and in Team organizations that have per-workspace and per-channel controls.